# How to Manage an Agent in Claude Managed Agents for Amazon Bedrock

The beta Claude Managed Agents API for Amazon Bedrock handles agents through five endpoints under `/anthropic/v1/agents`. In the paths below, `{agent_id}` stands for the ID of one agent.

```
POST /anthropic/v1/agents
GET  /anthropic/v1/agents
GET  /anthropic/v1/agents/{agent_id}
POST /anthropic/v1/agents/{agent_id}
POST /anthropic/v1/agents/{agent_id}/archive
```

1. **Create the agent.** Send `POST /anthropic/v1/agents`.
2. **Find it among other agents.** Send `GET` to the same path to list agents. Each entry is a `BetaManagedAgentsBedrockAgentListItem`, an object with only a limited set of fields.
3. **Read the full agent.** Fields such as `system`, `tools` and `metadata` are absent from list entries. Take the entry's `id` and call `GET /anthropic/v1/agents/{agent_id}`. To read a version that is not the current one, retrieve the agent with `version` as well.
4. **Check the model settings.** A list entry describes the model with `BetaManagedAgentsBedrockAgentListItemModel`, which holds the model's ID only. The model's other settings come from retrieving the agent, as in the previous step.
5. **Change the agent.** An update is a `POST` to `/anthropic/v1/agents/{agent_id}`, the same path that `GET` uses for retrieval.
6. **Archive the agent.** Send `POST /anthropic/v1/agents/{agent_id}/archive`.

Two of the paths serve two operations each, and the HTTP method selects between them. On `/anthropic/v1/agents`, `POST` creates and `GET` lists. On `/anthropic/v1/agents/{agent_id}`, `GET` retrieves and `POST` updates. Archiving is the one operation with a path suffix of its own.